The Google Drive connector is the Claude connector for files: it lets Claude search a person's Drive and read what it finds there. Email and calendars are handled by other connectors. Claude searches email through the separate Gmail connector, and it searches a calendar through the separate Google Calendar connector. A person picks among the three according to what they want Claude to search.